**The `<parties involved>` sample in the combining prompt**

`<parties involved>` is the sample XML header that demonstrates the output layout in the final prompt of Anthropic's legal meta-summarization example, the step where Claude merges chunk summaries into one. The tag pair wraps the bullet `- Sublessor: [Name]`, showing bullet points nested within a header for each section. Two further instructions follow it: mark anything the document does not explicitly state as "Not specified", and skip the preamble.

```text
Provide the summary in bullet points nested within the XML header for each section. For example:

<parties involved>
- Sublessor: [Name]
// Add more details as needed
</parties involved>

If any information is not explicitly stated in the document, note it as "Not specified". Do not preamble.
```